**Where tool outcomes arrive: a comparison for Claude Agent SDK for TypeScript hosts**

A host that renders tool activity has to know where each kind of outcome appears in the message stream. Three cases changed in releases 0.3.243, 0.3.257 and 0.3.260.

The first case is a PDF opened by the Read tool. Earlier versions delivered the file content as a separate `user` message after the tool result. Version 0.3.243 changed this so that the `document` block arrives inside the `tool_result` content. A read that uses `pages` yields page `image` blocks, and those arrive inside the `tool_result` content too. A renderer should handle both block types there.

The second case is a file returned by an MCP (Model Context Protocol) tool. Such tools can return `resource_link` blocks. Version 0.3.257 added `tool_use_result.resourceLinks` on the user messages that carry MCP tool results, holding those blocks. The host can render the returned files from that field and leave the result text unparsed.

The third case is a failure of the StructuredOutput tool. A run can end with an `error_max_structured_output_retries` result, and version 0.3.260 changed that result to append the last StructuredOutput tool error. The same release made validation errors specific: they name the offending key, the allowed values, and the actual length or count.

| Outcome | Where to look | Version |
|---|---|---|
| Read tool PDF content | inside `tool_result` content | 0.3.243 |
| MCP `resource_link` blocks | `tool_use_result.resourceLinks` | 0.3.257 |
| Last StructuredOutput error | appended to the `error_max_structured_output_retries` result | 0.3.260 |